Safety metadata stays in place when a Claude for Legal output takes the form of a dashboard. Sources, scope, flags and before-relying information must appear there in a single block, formatted exactly as in any other output. That block is called the reviewer note, and Anthropic's dashboard template for the project, `references/dashboard-template.md` in the claude-for-legal repository, makes it one of the six parts of a dashboard.